**Security review question: if I enable web fetch in a Messages API request, what stops Claude from opening any address on the internet?**

URL validation does. For security reasons, the web fetch tool on the Claude API only fetches a URL that has already appeared in the conversation context. Three places count by default:

- messages from the user
- results returned by client-side tools, meaning the tools your own application executes
- results of earlier web search or web fetch calls

An address that shows up nowhere on that list is refused with the error code `url_not_in_prior_context`. If your reviewers want a shorter list, the optional `url_sources` parameter on the tool definition can turn off any of the three sources or limit tool results to specific tools.